**I've been digging through `claude-lock.json` to work out whether our scheduled agent ran over the weekend, and I can't find anything. Is that tracked somewhere on Claude's side?**

Yes, but not in that file. A scheduled deployment in Claude Managed Agents keeps a history of its runs, so the deployment's run history is where to check on the weekend.

The lockfile has a different job. `ant apply` (CLI 1.30.0 or later), the command that creates and updates Claude API resources from files in your repository, writes `claude-lock.json` to record the ID of each resource it created, plus the organization and workspace those resources live in. Later applies use it to update the same resources rather than create new ones.